**Building a reviewer form that generates EFS Safety Case responses for Bedrock. What rules should the "confirmed violation" path enforce?**

Three rules cover it. A Safety Case is the file that Enterprise Frontier Safeguards (EFS) on Amazon Bedrock places under `review-cases/` when automated review finds possible misuse. When your reviewer confirms the misuse:

1. Set `determination` to `violation` instead of `no_violation`.
2. Fill `policy_categories` with categories copied from the Case's own `policy_categories`, including only the ones the reviewer confirmed, with a maximum of four.
3. Use the category `other` when none of the Case's categories fits.

A practical form shows the Case's categories as checkboxes, caps the selection at four, and offers `other` as the fallback. Don't let it add extra fields, since those get the response dropped.